**Writing your own session-wide instructions for Claude Code**

When none of the built-in styles gives the voice or role you want, Claude Code accepts your own instructions in a Markdown file, placed after a frontmatter block of metadata. Whatever the file is called becomes the style's name, and a `name` field in the frontmatter overrides that. VS Code users on Claude Code v2.1.261 or later can skip creating the file by hand, because the extension's **Output styles** menu can produce it. Such a file is called a custom output style.